**We run Datadog, another team uses Splunk. Which monitoring platforms can the AWS Agents for DevSecOps plugin query?**

Both of yours are on the list. In the AWS Agents for DevSecOps plugin for Claude Code, AWS Ops Agent runs telemetry queries across five named tools: Grafana, Datadog, Splunk, New Relic and CloudWatch. AWS Ops Agent is the agent responsible for the plugin's operations and release work, and its incident investigations query logs, metrics and traces in the observability tools you have connected. One of the plugin's example prompts targets Grafana directly: "What's alarming in my Grafana dashboards?"